**Why Claude Desktop's configuration window turns read-only**

A user may find that Claude Desktop's in-app configuration window can't be edited and that local values saved in `configLibrary/` no longer apply. This is what happens when the organization's managed configuration has taken effect on the device. The trigger is at least one key that isn't an app-behavior key, set in a managed source such as an MDM profile or registry policy.